Money is tight at a four-person company building a language-learning app, and the technical cofounder has put off measuring the team's Claude Code use because she assumes that programmatic reporting is a paid extra.

For Claude Console organizations on the Claude API, the Claude Code Analytics API is free. It returns daily Claude Code productivity metrics for each user. There is one condition: the organization must have access to the Admin API, of which the Claude Code Analytics API is a part. With that access in place, an organization admin goes to the Admin keys page in the Claude Console (https://platform.claude.com/keys/admin-keys) and creates a Console Admin API key, which begins with `sk-ant-admin01-`. The cofounder's script passes that key in the `x-api-key` header of each request.